**What gets copied when a user brings sign-ins from another browser**

Bringing sign-ins into the built-in browser of Claude Desktop on third-party (3P) starts with all websites selected, even bank and email sites, and the user chooses which ones to import. Some sites store a sign-in in local storage, so that storage comes along with the cookies from Chrome, Edge, and Brave. Windows users can import only from Firefox. Once an admin has set `builtinBrowserDataImportEnabled` to `true` on version 20.12914.0 or later, the user begins by opening the pane's menu and selecting **Import cookies…**.